**Which organizations can read Claude Academy enrollments through the Admin API?**

*Before I start building: is this open to any org, or are there restrictions?*

Two conditions decide it. First, the Admin API endpoint that lists Claude Academy enrollments (each one a member's record in one of Anthropic's courses on using Claude) is available only to Claude Enterprise organizations. An organization of any other kind can't use it.

Second, being on Claude Enterprise isn't always enough: the endpoint isn't available to Claude Enterprise organizations that have HIPAA readiness enabled. Confirm both points before you write the integration. Your organization must be Claude Enterprise, and HIPAA readiness must be off.